The Superhuman Docs plugin, which connects Claude with Superhuman Docs, lists 24 tools on its Claude marketplace page. Most of them are named for the object they act on: documents, pages, content or tables. The remaining three are general tools outside those groups, and they are named `tool_guide`, `name_match` and `url_convert`.